The authentication-method actions `interactive` and `managed` can show up among an Anthropic RBAC Role's permissions when the Anthropic Terraform provider (public beta) reads them through `anthropic_rbac_role_permissions`. The resource kinds that carry them can alternatively carry the scope action `grant` or a tool-access action, meaning `use` or `always_allow`. Two kinds have this three-part vocabulary, and they are `connector` and `all_connectors`.